**Questions and answers about the GrowthBook MCP Server**

**Where is it listed, and who built it?**
It appears in the Claude marketplace as the Growthbook plugin. Ryan Feigenbaum is credited as its maker.

**What does the Verified label on the plugin mean?**
Verified is a developer tier. Plugins in that tier come from developers whose identity has been verified by Anthropic, and the Growthbook plugin is one of them.

**What does the server connect to?**
It connects AI assistants to GrowthBook, an open source platform for feature flagging and experimentation.

**Which tasks does it cover?**
The marketplace listing names four kinds of work: creating feature flags, setting up A/B tests, analyzing the results of experiments and managing the experimentation workflow. It says that these can be done directly from an AI coding assistant.

**Which tools relate to experiments?**
The tool list includes `create_experiment` and `get_experiments` for experiments themselves. It also has `get_metrics` and `get_attributes`.

**Are environments and projects covered?**
Yes. The server has `get_environments` for environments and `get_projects` for projects.

**Does it handle SDK connections?**
Two tools do: `get_sdk_connections` and `create_sdk_connection`. Of the four tools for environments, projects and SDK connections, `create_sdk_connection` is the only one whose name begins with `create`.